# Code review: static headers on a Bedrock upstream

**Change under review:** a `headers:` map added to an Amazon Bedrock upstream in the Claude apps gateway's `gateway.yaml`. The upstream signs requests with AWS SigV4 and sits behind a company proxy that attributes traffic by header.

```yaml
    headers:
      user-agent: claude-apps-gateway
      x-amz-team: platform
      x-cost-center: 4100
      x-internal: true
```

**Approach: approved.** `headers:` adds fixed headers to what the gateway sends to this single upstream, which suits a proxy that routes or attributes by header. Please confirm that every gateway replica runs Claude Code v2.1.277 or later, since the option requires it.

**`user-agent`: blocking.** The gateway reserves this name, as it does `authorization`, `x-api-key`, `host`, and `content-type`. It would refuse to start and report the header in its startup error.

**`x-amz-team`: blocking.** Whole prefixes are reserved too: `anthropic-`, `x-goog-`, `x-amz-`, and `x-amzn-`. Pick a name outside them.

**`4100` and `true`: fix.** Numbers, `true`, and `false` need quotes so that YAML treats them as text. Any value must be printable ASCII with no leading or trailing space.

**Proxy behavior: check before merge.** In general, the provider sees these headers unless the proxy removes them. Removal isn't an option here. On a Bedrock or Claude Platform on AWS upstream that uses SigV4, the signature covers the headers, so the proxy has to pass them along exactly as received.

Suggested revision:

```yaml
    headers:
      x-source: claude-apps-gateway
      x-team: platform
      x-cost-center: "4100"
      x-internal: "true"
```